**Railway sandboxes: what are they?**

In Railway's Claude Marketplace listing, sandboxes are isolated, short-lived Linux virtual machines (VMs). Railway names three things they are meant for: agents, builds and untrusted code. An agent that needs to run commands, for example, could do that work in a sandbox kept apart from your other services. Railway says a sandbox can be created in seconds, which is the company's own claim about startup speed. Because Railway describes them as short-lived, they suit temporary work.